**Fifty requests, one renewal**

Registration for a university's advising sessions opens at nine, and Mei, who maintains the booking server, expects dozens of requests to land just as its Zoom credential runs out. She does not want each one to ask Zoom for a replacement.

The Zoom plugin for Claude addresses this with a refresh lock in its `TokenBroker` pattern, from the guide "Meeting + Webhooks + OAuth Refresh Orchestration". The lock is a shared promise named `refreshing`, used inside `getToken()` when the cached token cannot be returned:

```ts
if (!this.state.refreshing) {
  this.state.refreshing = this.refresh();
  this.state.refreshing.finally(() => { this.state.refreshing = undefined; });
}

return this.state.refreshing;
```

`refresh()` starts only when no refresh is in flight. Callers that need a token in the meantime receive that same promise and wait on it. When the refresh settles, the `.finally()` handler clears `refreshing`, so a later call can begin a new one.